Two co-founders of a tutoring app disagree about how to spend an afternoon. Deepak has not yet chosen a model and is still comparing options, while Lena already has a prototype running on Claude Opus 4.6 and thinks an introductory talk would waste her time. Anthropic's on-demand webinar with Shortcut and Hex, "Building Products on Claude Opus 4.6 — A Customer Success Story with Shortcut and Hex," is addressed to both of them. Anthropic says it is for people evaluating Opus 4.6 for their product and for people already building on it. It promises "concrete, practitioner-level insights you can use immediately," drawn from two product builders who run Opus 4.6 in production and a member of Anthropic's Applied AI team.